A screenwriting tool sets a one-minute limit on its Claude calls. Scene summaries requested in one piece get cut off at a minute, yet drafts shown live on screen keep flowing well past it. The developer suspects a bug.

Both results match how the `timeout` option works in the Anthropic TypeScript SDK (`@anthropic-ai/sdk`). With `new Anthropic({ timeout: 60 * 1000 })`, each attempt is limited to 60,000 milliseconds, but what the limit covers depends on the request.

For a non-streaming request, the API sends headers only when the response is complete. The limit therefore spans the whole time Claude takes to respond, and it covers reading the response body too.

For a streaming request or a file download, the limit covers only the wait for response headers and doesn't end a stream that has started. To stop a live draft, call `abort()` on the `client.messages.stream()` stream.